**I administer Claude Code for a few hundred developers. Which sandbox can I make mandatory through Claude Code's own settings?**

Only the built-in Bash sandbox. Of all the isolation approaches, it is the single one that Claude Code enforces itself. You deliver the `sandbox` settings keys through managed settings, in one of two ways: as a file managed by your MDM (device management system), or from claude.ai as server-managed settings. The example sandbox policy is the place to start.

Know its scope before rolling it out. It restricts Bash, PowerShell, and Monitor tool commands, while built-in file tools, MCP servers, and hooks still run on the host. It does not support native Windows, where WSL2, a container, or a VM is needed.